To reach a seller's messages and schedule, the skills in Anthropic's sales plugin can draw on several included servers. Microsoft 365, which requires organization-level setup, appears three times: as Outlook for email, as Outlook again for calendar, and as Teams for chat. Alongside it are Gmail for email, Google Calendar and Calendly for calendar, and Slack for chat. In the shared naming of the knowledge-work-plugins repository, these categories are `~~email`, `~~calendar` and `~~chat`.